A member's chat or Cowork spend may be missing from the `chat` and `cowork` rows when the Claude API's beta cost report (`/v1/organizations/analytics/cost`) is grouped by product. That happens for members who have switched on Chat and Cowork unified, which brings Cowork's features into claude.ai chat. Both kinds of usage from those members land under one separate value of `group.product`, namely `chat_cowork_unified`. Filtering on that value works only where the feature is available.